Test keys and production keys rarely deserve the same audience. Consider a team using Claude Managed Agents (beta) on Claude Models on Google Cloud (Anthropic managed) that stores each set in its own vault, the Managed Agents store for credentials. If both vaults live in one project, an IAM role granted there spans all of its workspaces, whichever vault each one holds. To keep the trust levels apart, the team places the two vaults in separate Google Cloud projects.